The engineer behind an online music tutoring site would like lessons to happen inside the site itself, so that students don't leave the page to join a call. Later, the company may want its support desk and phone calls built into its own software too.

A Zoom General App, the modular app type on Zoom Marketplace, handles this through embeds, which are SDKs that put Zoom functionality inside the developer's app. The App Types reference in the partner-built Zoom plugin for Claude (Anthropic's knowledge-work-plugins repository) lists three:

- The **Meeting SDK** embeds Zoom meetings.
- The **Contact Center SDK** embeds Contact Center.
- The **Phone SDK** embeds Phone functionality.

For the lessons, the engineer picks the Meeting SDK embed. The support desk idea would correspond to the Contact Center SDK, and the calling idea to the Phone SDK.